An executive at a help-center search vendor is about to accept new terms from Anthropic, thinking the change concerns one pilot customer. All forty customers share one Google Cloud project, so an engineer asks how far the signature reaches.

It can reach all of them. The terms are for zero data retention (ZDR), and the vendor uses Claude Models on Google Cloud (Google managed) with a linked project, meaning one connected to its Anthropic organization so that user profile IDs on requests match its user profiles, the per-customer records. On that platform, the link can give ZDR to every end customer in the project once the company accepts ZDR terms.

Disconnecting later is not a way out, because a platform can't unlink an account or project itself. The vendor should weigh the project-wide effect before anyone accepts.